An office IT coordinator named Devon is writing a short setup note for a finance team. Half of the analysts use Macs and half use Windows laptops, and they keep asking him where to get Anthropic's assistant for their spreadsheets and how to bring it up.

The product they want is Claude in Excel, which reads and edits a workbook from a sidebar through conversation. Devon's note needs three details:

- Install Claude in Excel from Microsoft AppSource.
- On Mac, open it with Ctrl+Option+C.
- On Windows, open it with Ctrl+Alt+C.

The two shortcuts differ only in the middle key: Option on a Mac, Alt on Windows. Devon adds a first thing to try after opening it, which is typing "Walk me through this model" on any spreadsheet the analyst has inherited.